**The SLA draft for our Claude API chatbot says "p90 under 10 s". How do I turn that into a work plan?**

Read two things out of the wording. The percentile is p90, the 90th percentile. The metric is whichever wait the 10 seconds refers to: time to first token, time to first visible output, or time to finish. Pin that down from what your code or logs time, then begin with the changes that move that metric.

Before judging anything, check that your timing data holds enough tasks to show a p90 at all. If it does, state for each result whether it meets the target or misses it. Once one result meets it, pushing further is optional and up to you.